**Scope of the Claude Tag access toggle**

The Claude Tag access toggle applies to Slack channels and DMs alike. It carries the label **Restrict to roles with Claude Tag access** on the Enterprise plan and **Restrict to your organization** on the Team plan, and under either label it governs both surfaces. On the Team plan, note that the toggle doesn't always require sign-in in Slack Connect channels.